**Questions and answers: human judgment and Claude Fable 5 at Rakuten**

The answers draw on Anthropic's July 2026 article about Rakuten and Yusuke Kaji, its General Manager of AI for Business.

**How much faster were Rakuten's agents?**
They closed issues roughly 10x faster across every domain.

**Why did that speed create a new constraint?**
The number of tasks Rakuten took on kept rising, and more agents did not supply more judgment. Human judgment became the limit, and progress depended increasingly on a person closing the loop.

**What did Kaji say changed for days-long agentic runs?**
Claude Fable 5 checked its own work far more often than any prior model, which in his view changed the calculus. "We tested Fable, and we love its capability for self-reflection and self-verification," he said. It understood its mistake before he pointed it out at 2 a.m. or 3 a.m., "so that I can sleep."

**Which behaviors did Kaji's team single out?**
They cited three that distinguished Claude Fable 5 from its predecessors. It corrected a wrong assumption before acting when the task state changed midway. It went back to first principles at every step, checking against the original intent unprompted. Its judgment on ambiguous calls matched the team's taste even with minimal guidance.

**What is "taste alignment"?**
It is Kaji's own coinage for that third behavior. Speaking to Anthropic, he said: "Taste alignment is smoother with Fable than any previous model from your company, or any other model we've used."